`enabled_for_admins` and `enabled_for_owners` are optional boolean-or-null fields on the `org_model_router_updated` activity, which the Claude Compliance API returns from `GET /v1/compliance/activities` for changes to the model router for unified Chat and Cowork. `enabled_for_admins` says whether the router is now selected for the built-in Admin role. `enabled_for_owners` says the same for the built-in Owner and Primary Owner roles. When either is selected, `enabled` is false. Each field is null if the update did not change that selection.